**How to test a plugin's MCP server locally**

This procedure comes from the mcp-integration skill in the plugin-dev plugin (anthropics/claude-plugins-official). It checks that a Model Context Protocol (MCP) server bundled with a Claude Code plugin works.

1. Configure the server in the plugin's `.mcp.json` file.
2. Install the plugin locally (`.claude-plugin/`).
3. Run `/mcp` and verify that the server appears. This Claude Code command shows all MCP servers, plugin-provided ones among them, and also reveals which tools are available.
4. Test tool calls from the plugin's commands.
5. Check the debug logs for connection issues.

Debug logging is turned on by launching Claude Code with a flag:

```bash
claude --debug
```

Four kinds of entry are worth looking for in that output: MCP server connection attempts, tool discovery logs, authentication flows and tool call errors.

The skill pairs these steps with a validation checklist of seven items. Each one should hold true:

- The MCP configuration is valid JSON.
- The server URL is correct and accessible.
- Required environment variables are documented.
- Tools appear in the `/mcp` output.
- Authentication works, whether by OAuth or by tokens.
- Tool calls succeed from commands.
- Error cases are handled gracefully.

Several items line up with the procedure. Step 3 tests whether tools appear in `/mcp`, step 4 tests whether calls succeed from commands, and the authentication flows in the debug log from step 5 help with checking that authentication works.